Someone who runs popups and forms in Poptin may want to check their performance, or change one by giving it a new name, pausing or resuming it, shifting it to a different domain, or removing it. The Claude marketplace has a plugin for these jobs on existing Poptin popups and forms. Poptin makes it, and its name is Pop Ups & Forms - Poptin.